Why can one colleague attest in claude.ai's **Security Center** while another only looks at it, and a third cannot open it? The same question applies to clearing attestations and to switching the page off and on. In each case the answer is the role that the member holds. Roles matter only where the organization has Security posture available, since without that availability even a suitable role opens nothing on the Security posture page.